**Q: How do I stop server-side fallback attempts from running in fast mode? My request has `speed: "fast"` and `fallbacks: "default"`, and I see no knob.**

A: There is no knob in that configuration. With `fallbacks: "default"` on the Claude API, no entry can set `speed`, so each attempt takes its speed from the request: fast if you have fast mode on that model and its fast mode rate limit isn't reached, standard otherwise. To control the speed, name the fallback models yourself. A `speed` on a named entry overrides what the attempt would take from the request. This entry, for instance, runs at standard speed:

```python
{"model": model, "speed": "standard"}
```